**Adding a 👍 in Linear through the API**

To put a 👍 on a Linear comment, a client sends the shortcode `"+1"` in the `emoji` field together with the `commentId`. An issue or a project update can be the target instead, through `issueId` or `projectUpdateId`. The linear-api skill in the claude-tag-plugins repository names the Linear GraphQL mutation for this `reactionCreate`, and taking the reaction away again is done with `reactionDelete(id)`.

```graphql
reactionCreate(input: { commentId: "...", emoji: "+1" }) { success }
```